**I've embedded a Zoom meeting in my site and want a dropdown that flips the meeting UI to another language while it's running. Is calling `ZoomMtg.i18n.load` by itself all the plugin's skill does?**

It does more than that. The pattern in the Zoom Meeting SDK Web skill, part of the partner-built Zoom plugin in Anthropic's knowledge-work-plugins repository, makes three calls in order when the language selector fires its `change` event. First comes `ZoomMtg.i18n.load(lang)`, then `ZoomMtg.i18n.reload(lang)`, and last `ZoomMtg.reRender({ lang })`. The `lang` value is taken from the selector itself. `ZoomMtg` is the object used by Client View, the SDK's full-page integration option.

```javascript
// Change language at runtime
document.getElementById('language').addEventListener('change', (e) => {
  const lang = e.target.value;
  ZoomMtg.i18n.load(lang);
  ZoomMtg.i18n.reload(lang);
  ZoomMtg.reRender({ lang });
});
```